**Sending two values for one header after upgrading `anthropic` to 1.x**

Some 0.x code spelled a header name in two casings so that both lines were sent. Version 1.x of the `anthropic` Python SDK treats such names as the same header and keeps only the later entry. To deliver both values, join them with a comma under a single name. A separate breaking change concerns value types: passing `bytes` as a header value now raises, and the fix is `.decode()`.

```python
# 0.x: relied on both lines being sent
default_headers = {"X-Tags": "one", "x-tags": "two"}

# 1.x: one comma-joined value
default_headers = {"X-Tags": "one,two"}
```